A language tutoring company runs many agent conversations a day. Staff spot-check a few each week, and the lead developer would like every finished conversation to be looked over after the fact.

For Claude Managed Agents (beta), an optional safeguard covers this: an offline reviewer that reads every transcript. It is a review job that you run yourself, and it works by reading each session's events.

The recommended pattern is to run the job on a schedule and review each session that went idle or terminated. The tutoring team could run its job nightly, pick up the sessions that reached either state, and read through their events. Session transcripts persist until they are deleted, so the team should review a session before deleting it.